The `/create-docker-mcp-tunnel` command in Anthropic's mcp-tunnels plugin tells Claude to close with a summary: the deployment directory (`$DIR`), the configured routes, the tunnel domain and the exact URL at which Claude reaches the server. Claude is also to remind the user that the tunnel token is a live secret in `$DIR/.env` (chmod 600, gitignored). Since this is a local-testing setup, the command has Claude refer the user to the "Deploy with Docker Compose" or "Deploy with Helm" guide for a hardened or programmatic-access deployment.